Correct Google Cloud settings may be bypassed if other Anthropic credentials are present when `ant` runs, because the CLI can pick those up instead. Before calling Claude Models on Google Cloud (Anthropic managed), confirm that you have no API key, no authentication token, and no configuration profile selected through `ANTHROPIC_PROFILE` or `--profile`. Check Anthropic's federation variables too: `ANTHROPIC_IDENTITY_TOKEN`, `ANTHROPIC_IDENTITY_TOKEN_FILE`, `ANTHROPIC_SERVICE_ACCOUNT_ID`, `ANTHROPIC_ORGANIZATION_ID`, and `ANTHROPIC_FEDERATION_RULE_ID`.